**Comparison: what teams do and what IT controls in Gumloop**

Gumloop, an AI agent platform on the Claude Marketplace, describes one role for the teams that build agents and another for IT, which sets the limits on those agents. The table sets the two side by side, following the claims in Gumloop's listing.

| Topic | Teams and individual users | IT |
|---|---|---|
| Main activity | Anyone at the company can build and use agents to automate their work. | IT controls the bounds within which agents operate. |
| Models | Teams can choose Claude as the model their agents use. | IT controls which models agents use. |
| Knowledge and data | Teams share agents, skills and knowledge across the company. | IT controls what data agents can access. |
| Actions and spend | Colleagues build, test and publish agents collaboratively. | IT controls what actions agents can take and how much they can spend. |

The models row involves both groups, since Claude is a choice open to teams while IT holds control over the models that agents use. Under the heading "Stay in control", the listing names five areas of company-wide control: access, approved tools, models, data movement and spend.

What users get out of their agents can take several shapes. Gumloop's Artifacts feature converts agent output into three forms, which are versioned files, live dashboards and interactive tools.